**Q: I use prompt caching on long Claude API conversations and I'm about to add thinking. Are those independent, or will one affect the other?**

Treat them as connected. Thinking on the Claude API interacts with the prompt cache, and certain changes invalidate that cache. It interacts with context too, since thinking counts against the context window under documented rules. For a long conversation, that gives you two things to verify before shipping: how thinking is counted toward the window, and which changes break your cache. Both are answered in the thinking context and caching reference in the Claude Platform docs, along with a related point that varies by model, namely which earlier thinking blocks are kept.